At a small advisory firm, a portfolio associate wants an agent that follows today's market moves. Down the hall, a paralegal wants a tool that surfaces recent rulings. Both depend on information that changes quickly.

Anthropic named both fields as use cases when it introduced web search on the Anthropic API on May 7, 2025. Web search is a tool that gives Claude access to current information from across the web. For financial services, Anthropic described AI agents that analyze real-time stock prices, market trends, and regulatory updates. For legal research, it described tools that access recent court decisions, regulatory changes, and legal news.

The firm's developer would build either one the same way, by enabling the web search tool in requests to the Messages API. Anthropic said every web-sourced response includes citations to source materials.